**`cc_entrypoint` in Claude Code gateway requests**

`cc_entrypoint` holds the name of the Claude Code app in use. Claude Code 2.1.346, released December 11, 2026, added it to `metadata.user_id` in requests that go through an LLM gateway. Anyone who does not want the value sent can leave it out with this setting:

```
CLAUDE_CODE_ATTRIBUTION_HEADER=0
```